# Briefing for a primary owner: approving a security-audit key

Your security team has asked for a key so that its audit integration can read plugins through the Plugins API, a Claude Enterprise feature. Four points describe what the approval grants.

**The fitting scope is `read:org_audit`.** It is read-only and meant for security-audit integrations. Besides every Plugins API `GET` endpoint, archive downloads among them, it opens the read endpoints of User management and the Compliance API. The integration cannot write with it or validate a marketplace.

**It can stand in for `read:plugins` on reads.** An endpoint that requires `read:plugins` also works with `read:org_audit`, or with `read:compliance_org_data`. Marketplace validation is excluded for both, and the second scope works only while the Compliance API is on.

**It reaches members' own plugin files.** Members can keep plugins in personal marketplaces. The key can download those files, including ones that claude.ai's admin settings do not display. Issuing `read:plugins` would not narrow this, because all three read scopes have the same access. The Compliance API Activity Feed can record the downloads, but no record is guaranteed.

**How the key is created decides how many organizations it sees.** If your company links several Claude organizations under one parent, a `read:org_audit` or `read:compliance_org_data` key created for all linked organizations can read any of them that has access to the Plugins API. A parent-bound key passes `organization_id` and can then download members' plugin files there as well. Keys with `read:plugins` or `write:plugins` never leave the organization in which they were created.